The TypeScript LSP plugin for Claude Code integrates a language server for TypeScript and JavaScript. Its listing in the claude.com plugin marketplace says this integration "provides the same code intelligence features you'd expect from a full IDE" (integrated development environment). The comparison is the listing's own claim. The features it names are go-to-definition, find references and real-time error checking across an entire project.